**I want Claude Code working in a worktree on a bugfix branch that already exists. Can I just set `worktree.baseRef` to the branch name?**

No, `worktree.baseRef` doesn't accept a branch name; its values are `"fresh"` and `"head"`. Create the worktree with Git directly. That is the approach to take over Claude Code's `--worktree` flag when you need to check out a specific existing branch or want the worktree placed outside the repository.

For an existing branch, replace `fix-issue-456` with a branch that is already in your repository:

```bash
git worktree add ../project-bugfix fix-issue-456
```

To make a worktree on a new branch, add `-b` and the branch name:

```bash
git worktree add ../project-feature-a -b feature-a
```

Then run `claude` from inside the new directory.